The Update API Key endpoint of the Claude API can be called with curl as shown below. `$API_KEY_ID` is the ID of the key being updated, while `$ANTHROPIC_API_KEY` is the credential, sent as a Bearer token in the `Authorization` header. The request declares a JSON content type, sends `anthropic-version: 2026-10-21`, and passes an empty JSON object as its body.

```bash
curl https://api.anthropic.com/v1/organizations/api_keys/$API_KEY_ID \
    -H 'Content-Type: application/json' \
    -H 'anthropic-version: 2026-10-21' \
    -H "Authorization: Bearer $ANTHROPIC_API_KEY" \
    -d '{}'
```